**I've compared bids for years without a formal schema. Why does claude-for-manufacturing bother with a supplier-bid contract?**

The contract gives its own answer: "`fields_missing` is the reason this contract exists." That field is the required list, on each supplier bid record, of every mandated field the supplier did not supply. The contract reasons that a buyer reading three bids sees three prices. What the buyer cannot see is that one of the bids never stated a lead time, a minimum order, or whether it accepts the right of access. The list is computed at ingest by checking every mandated field, not by noticing what stands out.